`session.updated`, `session.outcome_evaluation_ended` and `session.budget_reached` are among the session event types in the Claude API's beta webhooks. Their data objects differ only in the `type` string. Each has `session_id`, the ID of the session that triggered the event, plus `organization_id`, `workspace_id` and `id`. The `id` field is deprecated, and `session_id` is its replacement on session events.

```json
{
  "type": "session.budget_reached",
  "organization_id": "<organization ID>",
  "session_id": "<session ID>",
  "workspace_id": "<workspace ID>",
  "id": "<session ID, deprecated field>"
}
```